**Q: How do I get Zoom recordings saved off before they expire?**

The Recording & Transcription guide in the partner-built Zoom plugin for Claude (anthropics/knowledge-work-plugins) offers two options. The first is event-driven: when the `recording.completed` webhook arrives, which happens after Zoom finishes processing a cloud recording, your handler archives it right away by passing the payload to `archiveRecording`.

```javascript
app.post('/webhook', async (req, res) => {
  if (req.body.event === 'recording.completed') {
    await archiveRecording(req.body.payload);
  }
});
```

The second option is a batch download through a scheduled job that lists recent recordings and archives them. Either approach addresses the same deadline, since the guide says Zoom cloud recordings auto-delete based on account settings (30-120 days).